`seedance-2.0-r2v`, Seedance 2.0 reference-to-video, is the default model of the QuickDesign skill's UGC video pipeline for talking-avatar videos. The skill calls it the only currently active model with all four primitives the method depends on. Reference labels (`@Image1`, `@Image2`) anchor identity and setting. Audio reference (`audio_urls`) locks voice character across segments without TTS (text-to-speech) chains. Durations are integers from 4 to 15 seconds. The price is reasonable for iteration, at about 440–520 credits per 11–13s segment with audio.